**Where the first one goes**

Aisha, a graduate student writing analysis code, wants a command to run automatically at a certain moment in her Claude Code sessions. She searched her home folder for a place to configure this and found no settings file at all.

What she wants is a Claude Code hook, a user-defined shell command that Claude Code runs at a specific lifecycle point. A hook is created by adding a `hooks` block to a settings file, for example `~/.claude/settings.json`. When that file doesn't exist yet, she simply creates it and puts the block inside.

There is also a route that avoids writing JSON by hand. In the Claude Code CLI, Aisha can describe the behavior she wants, such as a desktop alert whenever Claude is waiting for her input, and ask Claude to write the hook for her.